# Threat table: five ways a log response could mislead, and the check that stops each

Anthropic keeps one transparency log (beta) per organization with Access Transparency enabled, read through the Compliance API. A checkpoint is a signed statement that commits to every log entry through a Merkle root hash. A verifier treats every API response as untrusted, so each check answers a specific failure.

| If a response... | The verifier... |
| --- | --- |
| carries a checkpoint for some other log | compares the checkpoint's first line, byte for byte, with `axt.anthropic.com/<organization UUID>`, a string it builds itself, and rejects a mismatch before looking at signatures or anything else |
| offers an unfamiliar key in the verifier key set | computes the SHA-256 of the base64-decoded `public_key` locally and drops the key unless that fingerprint is in Anthropic's Published key fingerprints table and the algorithm is supported |
| omits a key that should be signing | rejects the newly fetched checkpoint, because the published table, which also supplies each key's dates, decides who must sign |
| reports a smaller tree, or the same size with another root hash | fails the append-only check against the checkpoint saved on the previous run |
| lists a new event with no `transparency_log_leaf_index` | flags it, since no event may newly appear without an index while the organization is enrolled |

The last row has one exception. Events that lacked an index on the verifier's very first run are the organization's pre-log history.

One further failure comes from the verifier itself. Software that supports none of the signing algorithms ends up requiring no key, and a loop over zero keys finds nothing wrong. That outcome is a rejection of the newly fetched checkpoint, just like an absent signature line or an invalid signature for a required key.